**Platform comparison: 403 and lasting 404 errors on flagged message reads**

Reading a flagged message through the Safety Cases API can fail for different reasons depending on where your organization runs Claude. This comparison covers Claude Platform on one side, and Claude Platform on AWS and Claude Models on Google Cloud (Anthropic managed) on the other.

**403 errors**

| Platform | Remedy |
|---|---|
| Claude Platform | Use an access token for flagged messages with the `flagged_messages:read` scope, belonging to a user or service account with the admin role. Unset `ANTHROPIC_API_KEY` and `ANTHROPIC_AUTH_TOKEN` when they contain other credentials. With an IP allowlist in place, send from a listed address. |
| AWS or Google Cloud | Compare your setup with every step of the Safety Cases API's "Get access" procedure. |

**404 errors that persist for particular messages**

Two possible causes apply everywhere: the message has expired or lost its flag, or it appears in none of your Safety Cases.

User profiles matter on all three platforms, with different conditions. On Claude Platform, the cause can be that the message was sent with a user profile and your credential can't read such messages, or that the `anthropic-user-profile-id` header doesn't match the message. On AWS and Google Cloud, having sent the message with a user profile is itself a possible cause.

Three more causes are listed for AWS and Google Cloud only:

- The message predates the workspace's use of its safety data bucket.
- The message predates the availability of message reads on that platform.
- No stored copy exists. Such a read can end in a 404, or it can come back with no content.

These lists name possible causes and aren't exhaustive.